Three help desk tickets reach Leila about pictures in Claude's answers. One teacher gets them instantly, another is asked for permission first, and a third never gets any.

All three use image search with Brave in Claude Desktop on third-party (3P), which needs version 20.10192.0 or later, the built-in `websearch` server with `provider` set to `brave`, and `mcpAppWidgetsEnabled` set to `true`.

Searching for images without asking is the normal case. Claude asks first only if the user has set the search server to **Needs approval**, or if `mcpPersistentAlwaysAllowEnabled`, the setting for standing approvals, is `false`.

Image search is unavailable when the administrator turns off web search or requires approval for it, when the user has blocked the search server, and in Code sessions. Leila asks the third teacher whether he blocked the server or is working in a Code session rather than the Claude tab.